**Long bash commands stopped being killed in Claude Code 2.0.19**

Until October 15, 2025, a bash command that ran for a long time in Claude Code could be killed. Version 2.0.19 replaced that behavior by sending such commands to the background on its own. Users who wanted to adjust this automatic backgrounding were pointed to one environment variable:

```
BASH_DEFAULT_TIMEOUT_MS
```